**Missing `stdout` in a Claude code execution result**

*I read `stdout` from the code execution output in Claude API responses. On one `code_execution_tool_result` block the field wasn't there and my handler crashed. Where did it go?*

Check what kind of result is nested in that block. A `code_execution_tool_result` block carries code execution output, and it can contain an `encrypted_code_execution_result`. That variant has a field named `encrypted_stdout` instead of `stdout`, so code that reads `stdout` unconditionally finds nothing.

Make your handler recognize `encrypted_code_execution_result` and expect `encrypted_stdout` there. The outer `code_execution_tool_result` block is possible when another tool in the request lists code execution in its `allowed_callers`, which `web_search_20260209` and later web search versions do by default.